**Q: Where do I see the grader's verdict on my Managed Agents outcome, plus how many tokens the grading used?**

Both are on `span.outcome_evaluation_end`, which the Claude API's Managed Agents beta emits when an outcome evaluation cycle completes. An outcome is a description of what the agent should produce. The event carries:

- `result`: the verdict.
- `explanation`: a human-readable account of the verdict. For `needs_revision`, it describes which criteria failed and why.
- `iteration`: the 0-indexed revision cycle, matching the start event.
- `outcome_id`: the outcome evaluated.
- `outcome_evaluation_start_id`: the id of the corresponding `span.outcome_evaluation_start` event.
- `usage`: token usage summed across all grader model requests within that cycle.

Because `usage` covers one cycle, an outcome that goes through several cycles reports its grader tokens across several end events.